A field-inspection app runs on tablets with a slow uplink. Inspectors hold long conversations with Claude that accumulate large payloads. The developer set up prompt caching on the Claude API and confirmed cache reads in the usage data, yet later calls still take a while to start responding.

Prompt caching covers only part of that wait. It spares the model from re-reading the prefix, the repeated opening part of the prompt. Every call still uploads the whole conversation, and the API handles all of it again before the model starts.

A message thread targets that remaining part, because each call after a conversation's first sends only its new messages. A thread caches nothing, and the model still reads the whole conversation. The developer should therefore keep caching on and measure whole conversations with and without a thread, using the time to first token that the tablet sees.